**Access prerequisites for Claude Code GitHub Actions with a cloud provider**

Claude Code GitHub Actions needs two kinds of permission before it can be set up with a cloud provider. Admin access to the repository where the action runs lets you install a GitHub App and add secrets. Permission to create identity resources in the cloud account covers different objects per vendor:

- **AWS**: IAM roles and OpenID Connect (OIDC) identity providers
- **Google Cloud**: Workload Identity Federation resources and service accounts
- **Azure**: Microsoft Entra applications